**Interview question: "Your Claude API agent restarts and knows nothing about yesterday. It already uses compaction. What went wrong?"**

*A weak answer* proposes tuning compaction so that it keeps more. This misreads what compaction is for.

*A strong answer* starts with scope. Compaction addresses a conversation that is likely to reach or exceed the context window limit. Near that limit, earlier context is summarized server-side into a compaction block. All of this happens within one session, so it has no bearing on what the agent knows after the session is over. Context editing, the pattern that clears stale content from the transcript, is also confined to a session.

The missing piece is memory. With memory, Claude reads and writes files in a memory directory. Those files survive process restarts and persist across sessions, which is what "remember yesterday" requires.

*Follow-up: "Should compaction be removed, then?"*
No. The patterns answer different symptoms, and a candidate should be able to match them:

- State must outlive a single conversation: memory.
- The conversation is heading for the context window limit: compaction.
- Old tool results and completed thinking are cluttering a many-turn transcript: context editing.

An agent that shows more than one symptom uses more than one pattern, and many long-running agents use all three.

*Follow-up: "What would you review in the existing compaction code?"*
The handling of `response.content`. How the application treats that field is critical whenever compaction is in use, so it deserves attention even though it is not the cause of the cross-session forgetting.

*What the interviewer is listening for* is the distinction between within-session patterns (context editing, compaction) and the cross-session pattern (memory).